Five methods, taken in a set order, are listed for learning what a user's company does before sales work is tailored to it. Fetching the `Me` object comes first and a Common Room lookup of the company comes second. Web search is third, a check of what the user has already said in the session is fourth, and asking the user once is last. This sequence appears in my-company-context.md, a reference file of the Common Room plugin in Anthropic's knowledge-work-plugins GitHub repository.